**Answer first, work afterward: ordering in an MCP task handler**

On an HTTP server or a claude.ai connector server, a Model Context Protocol (MCP) tool that returns a task to Claude Code should order its steps carefully. Accept the job, send the task object in the `tools/call` response, and then run the slow part, such as a build. Doing the slow part before replying risks starting the answer too late, because the task answer must begin within Claude Code's per-request timer.